A marketing director adopted machine translation to save time and money, and now regional teams complain about how the copy reads. He wonders whether translation vendors have faced the same tension.

Lokalise, a localization platform that uses Claude to power its AI translation engine, described a similar path. In the Lokalise case study on claude.com, CMO Etgar Bonar said: "Our journey with AI started with helping customers get translations faster and more cost-effectively, but we soon realized that quality matters just as much."

That insight led Lokalise to build an AI-driven localization process that bridges the gap between machine and human translation without compromising efficiency. In practice, the platform compares translations from multiple large language models and selects the best, and translators can accept, modify or reject Claude's suggestions in the Expert Editor.